`https://$ANTHROPIC_FOUNDRY_RESOURCE.services.ai.azure.com/anthropic/v1/messages` is the endpoint for the Claude Messages API on Microsoft Foundry. It accepts a POST request carrying input messages, and the model generates the next message in the conversation. The shell variable `$ANTHROPIC_FOUNDRY_RESOURCE` holds the Foundry resource, which becomes the subdomain in front of `services.ai.azure.com`. After the host comes the path `/anthropic/v1/messages`.

```
POST https://$ANTHROPIC_FOUNDRY_RESOURCE.services.ai.azure.com/anthropic/v1/messages
```